When should a platform move a customer's traffic off Enterprise Frontier Safeguards (EFS) after a status check? First it confirms that the customer is on EFS, because a customer who gets zero data retention (ZDR) instead falls under the rules for stopping ZDR. For an EFS customer, the trigger is on their user profile: a status of `rejected` in `programs.efs.status`, which C# and Go spell `Programs.Efs.Status`.